**Adaptive thinking with a tool: what the output contains**

Adaptive thinking lets Claude Opus 5 decide when to reason before answering, and `"display": "summarized"` returns that reasoning. Combine both with a tool in an agent loop, for example a `get_weather` tool and a request to plan a two-stop road trip weighing weather and drive time. The output shows thinking blocks that work through the trade-offs, then tool calls that check each city, and finally a text block with the recommendation. The setting in the Python SDK is:

```python
thinking={"type": "adaptive", "display": "summarized"},
```